To save API calls, a PHP developer at a recruiting-software company wrote a sync that re-fetches only customers whose profile timestamp moved since the last run. A customer's approval for enterprise safeguards changed, and the sync skipped them.

The timestamp is not a reliable signal. On Claude Platform, a change in Enterprise Frontier Safeguards (EFS) status doesn't always update the user profile's `updated_at` field, spelled `updatedAt` in PHP and Java and `UpdatedAt` in C# and Go. That field therefore doesn't show which customers to check again.

She should drop the timestamp filter. The `user_profile.program_status_updated` webhook event names a profile whose status might have changed, in `data.user_profile_id`. A scheduled check handles changes that send no event. In both cases, she retrieves the profile with `GET /v1/user_profiles/{id}` and reads `programs.efs` for the current status.